Explaining a complicated modifier or node setup, repeating one change over many objects, removing data that nothing uses, and extending Blender's interface with a new tool written in Python are all jobs a Blender user can hand to Claude. They become possible after connecting Claude Desktop to a Blender session on the same computer. The piece that makes the link, through Blender's Python API, is the Blender connector.